At a logistics company, staff use Claude Desktop through a third-party provider, and Bilal administers it with managed settings, the configuration that an organization applies centrally. He adds the auto mode model variable there, sees that the `claude` command on his laptop is up to date, and is puzzled that Desktop sessions behave as before.

Claude Code 2.1.323 (November 12, 2026) added support for `CLAUDE_CODE_AUTO_MODE_MODEL` in managed settings for Claude Desktop sessions on third-party providers. The release attached a condition: the support takes effect once Claude Desktop includes this version.

What matters is therefore the Claude Code version included in Claude Desktop. Bilal leaves `CLAUDE_CODE_AUTO_MODE_MODEL` in managed settings and tests again after staff have a Claude Desktop release that includes 2.1.323.